**Why can't our new developer get into a workspace that admins can see?**

*I invited a teammate to our Claude Platform organization as a developer and then expected her to have the workspaces we created. Our admins and billing person never needed to be added.*

Automatic access belongs to only two organization roles. Organization admins get the Workspace Admin role in all workspaces, and organization billing members get the Workspace Billing role, without anyone assigning it.

Members with the organization user or developer role are treated differently: they must be added manually to each workspace. Your teammate's developer role doesn't place her in the workspaces you created, so add her to each one she needs and assign her a workspace role there.